A hobbyist wrote a small Claude Code mod that shows a panel of build timings. Its headings use `bold`, and he wants more say over how the text looks and how the panel is spaced.

Claude Code 2.1.299 widened the styling options for the two elements he draws with. A mod's `Text` gained four additions: `size`, `weight`, `mono` and `tabular`. Its `Box` gained named spacing steps, which run from `xs` to `xl`, so he can choose spacing by name.

The same release affects code he has already written. `bold` is deprecated in favor of `weight`, so his headings should move to `weight` as he updates the mod, and any new `Text` he writes should use `weight` from the start.